`"schema_enforcement_failed"` arrives as the `stop_reason` of an HTTP 200 response when output from Claude Opus 5.6 or Claude Sonnet 5.6 never matches its schema. A success status is therefore no proof of conforming output, and code should read `stop_reason` before using the result. Amazon Bedrock differs: it returns a 400 for this same situation.

```json
{"stop_reason": "schema_enforcement_failed"}
```